**Contents of the on-device configuration copy**

Claude Desktop's configuration copy (version 2.7032.0 and later) is the part of the last Enterprise Admin Console configuration that a device keeps. It holds:

* the organization's ID and name
* the **Block essential telemetry** and **Block nonessential telemetry** switches
* the **Microsoft 365 native sign-in broker** and **Default Quick Entry shortcut** settings
* some restrictions, such as **Block nonessential services** turned on or **Allow local MCP servers** turned off

From Claude Desktop 7.37095.0, the restrictions also include **Block auto-updates** turned on.